**Section 7 of the NIH/FDA protocol template in anthropics/healthcare: what is it, and where does my text go?**

Section 7 of that clinical trial protocol template is titled "Study Intervention Discontinuation and Participant Discontinuation/Withdrawal". The study intervention is the drug, biologic or device being tested. Nothing is entered directly beneath the Section 7 heading, because the template directs that content be included under the relevant subheadings. Criteria for stopping the intervention belong in 7.1 Discontinuation of Study Intervention, while reasons for a person leaving the trial belong in 7.2 Participant Discontinuation/Withdrawal from the Study. The file is FDA-Clinical-Protocol-Template.md, part of the clinical-trial-protocol skill.